Late on a Friday, the volunteer developer for a chess club sketches Python plumbing so that Claude can click through a desktop tournament pairing program. He wonders whether all of it has to be written from nothing.

It doesn't. On Claude Platform, desktop control comes from the computer use tool, declared as `computer_toolset_20260801`, and both the Python SDK and the TypeScript SDK have a computer toolset class for it. That class is in beta.

He has three starting points:

1. Use the computer toolset class in the Python SDK, accepting its beta status.
2. Start from a partner's integration.
3. Handle the tool calls himself: add `{"type": "computer_toolset_20260801"}` to `tools`, run each returned `tool_use` block in order in his own environment, send back one `tool_result` block per call, and call the API again.

The recommended place to begin is the SDK toolsets.